**`title` of a global entry point tool**

The `title` field should be set on any MCP tool marked as a global entry point, the mark that lets Claude list an MCP App on the Artifacts page. Claude displays the `title` with the connector's name. Keep it to 60 characters or fewer, and leave out Claude's name and Anthropic's name. For example, in the tool definition returned by `tools/list`:

```json
"title": "Example Studio"
```